**I'm new to the Anthropic Python SDK. What does deleting a user profile look like, and how can I tell it worked?**

Create a client and pass the profile's ID to `client.user_profiles.delete`. Here `profile_id` holds the `uprof_` ID that you stored when you created the user profile for that end customer:

```python
client = anthropic.Anthropic()

deleted = client.user_profiles.delete(profile_id)

print(deleted.id)
```

A successful response repeats the ID, which you read as `deleted.id`, and has `"type": "user_profile_deleted"`. Use credentials for the organization that created the profile. The call corresponds to `DELETE /v1/user_profiles/{id}` in the Claude API, and it can't be undone.